`message`, `done` and `error` are the three event types in the stream that the hosted research agent in Anthropic's claude-cookbooks repository returns from `POST /sessions/{session_id}/messages`. A `message` event carries a serialized SDK message, which is a SystemMessage, an AssistantMessage or a ResultMessage. A `done` event marks the turn as complete, and an `error` event carries the data `{"message": "..."}`.

```
event: message  — data is a serialized SDK message
                  (SystemMessage | AssistantMessage | ResultMessage)
event: done     — turn complete
event: error    — data is {"message": "..."}
```